A dry run sounds harmless to the developer of a library-catalog chatbot: attach the real Amazon S3 bucket from a script in the practice Anthropic organization, see it succeed, then repeat in the production organization.

That rehearsal would use up the bucket. In customer-owned storage, the Enterprise Frontier Safeguards (EFS) beta feature that keeps a workspace's Sealed Safety Data in a bucket in your own cloud account, the first use ties the bucket, its name, its key, and its roles to that organization. First use means selecting the bucket for a workspace and saving, creating a workspace with it, or, in the Admin API, the first attach request that succeeds. The tie should be treated as permanent. The developer shouldn't plan on the production organization using any of those four afterward, so the real bucket's first attach belongs in production.